**Wildcard `frameDomains` entries and directory listings**

A wildcard `frameDomains` entry, such as `https://*.example.com`, declares that an MCP App view in Claude embeds hosts below a domain. For a directory connector (one listed in the Connectors Directory), its reach depends on the origins that the listing allows:

- The listing has the same wildcard or a wider one: the entry matches all the hosts below the domain.
- The listing is narrower: the entry matches the listed origins that the wildcard includes.

Embedded sites load only under a Verified listing. Claude blocks the origin for a Community listing.